A developer maintaining a sports-recap writer on Claude Platform on AWS copied request settings from another project, and Claude Opus 4.6 costs now run a tenth above the estimate. The copied settings include `inference_geo: "us"`. The `inference_geo` parameter selects the inference geography, and on Claude Platform on AWS the value `"us"` (US-only inference) applies a 1.1x pricing multiplier for Claude 4.6 and later models. The default, `inference_geo: "global"`, uses standard pricing. One million base input tokens on Claude Opus 4.6 cost $5 under `"global"` and $5.50 under `"us"`. Since the recap writer has no need for US-only inference, the developer can set the value to `"global"`, or leave the parameter at its default, to return to standard rates.